A new Claude message thread started from a `compaction` block, the summary written by threshold compaction (beta `compact-2026-01-12`), can also include recent turns verbatim. They are placed after the `assistant` message that holds the block, and the list ends with a `user` message. On models with preserved thinking, the added turns must leave out their `thinking` and `redacted_thinking` blocks.